**Are data location and cloud sessions relevant to editing Claude Tag Bundles, or only to running Claude?**

Both affect edits in the Claude Tag API (beta, Claude Enterprise organizations only). For an organization that stores its data outside the US, a Bundle request that adds returns `503` on every try, so retry logic won't get past it. For an organization that isn't enabled to run Claude's sessions in the cloud, a request that adds can return `403` `remote_sessions_not_enabled`.

Either kind of organization is allowed requests that only remove, but it might be unable to add those entries back. If a compliance or customer-managed key restriction also describes the organization, that one determines the response instead.